**Asana date and rich-text fields**

`due_on` and `start_on` are plain dates in the Asana REST API, written `YYYY-MM-DD`, whereas `due_at` is an ISO 8601 timestamp. `completed_since` and `modified_since` take ISO 8601 or the literal `now`. For text, `html_notes` on tasks and `html_text` on stories (a task's comments and activity) use Asana's HTML subset, a restricted tag set wrapped in a single `<body>…</body>`. The plain fields `notes` and `text` are unformatted. The asana-api skill in Anthropic's claude-tag-plugins repository records these formats.